Gareth, a QA engineer, kicks off a long test run in Claude Code on his workstation and goes to cook dinner. He walks back to the screen every ten minutes, and once found the work had been waiting on a question.

Push notifications through the Claude app for iOS or Android remove those trips. When Remote Control is active, meaning the app is connected to the session running on his computer, Claude can send a notification to his phone when a long-running task finishes or when it needs a decision from him. He can also request one in his prompt:

```text
notify me when the tests finish
```

Two `/config` toggles cover these mobile push notifications. For projects, the conversations where Claude coordinates parallel threads of work, he can turn on push notifications too.